Noor, a data engineer, built a workflow that was supposed to have Claude write a summary automatically whenever it fired. She copied the step from a teammate's comment bot, and that step contains no instruction for Claude.

The Claude Code GitHub Action, `anthropics/claude-code-action@v1`, decides how to start based on its `prompt` input, which holds the instruction for an automated run. With `prompt` left out, the action waits for the trigger phrase in a comment. That phrase is set by the `trigger_phrase` input and defaults to `@claude`. With `prompt` set, Claude runs on the event without waiting for a mention.

Noor's fix is to add the instruction:

```yaml
- uses: anthropics/claude-code-action@v1
  with:
    anthropic_api_key: ${{ secrets.ANTHROPIC_API_KEY }}
    prompt: "Generate a summary of yesterday's commits and open issues"
```

Her teammate's bot correctly omits `prompt`, since it should act only when mentioned.